Google Search Console by Markifact is a plugin offered in the Claude marketplace. Its developer is Markifact, and its stated purpose is tracking rankings, clicks and indexing in Claude. The marketplace files the plugin under three categories: Marketing, APIs and Websites. Its listing page carries an "Add to Claude" link, which opens in a new tab.